**Once the seed companies have been pre-validated in the S&P Global funding-digest skill, what happens to the ones that don't check out?**

The funding-digest skill validates a sector's starting companies, its seeds, with one call:

```
get_info_from_identifiers(identifiers=[all_seeds_for_this_sector])
```

The results are triaged into two buckets. Seeds that resolve and show a `status` of "Operating" go on to competitor expansion. Names that are unresolved or turn out to be subsidiaries are retried with an alias or legal name from the seeds file, `references/sector-seeds.md`. Subsidiaries are noted for context, but the skill excludes them from funding queries.